Environment and skill requests can be refused after self-hosted Claude Managed Agents is rolled back to release 0.17 or an older one. Those versions, which have no workload authorization grants (the beta feature that gets OAuth access tokens for agents), reject one beta value on these two kinds of request. As part of the rollback, the operator has clients drop that value, which is `self-hosted-2026-12-01`.